`started_by_user` connects an agent-owned remote session to a person in the Compliance API, whose session endpoints are for Claude Enterprise organizations. It identifies the human who started the session when one is recorded. No starter may be on record, so the field can be `null`, as happens on some Claude Tag sessions. On user-owned sessions it is `null` as well, and the person is found in `user`.